**Q: Is a client assertion just a static client secret by another name? I've built OAuth integrations before, but not for Linked billing.**

No. In Linked billing (beta on the Claude API), a client assertion is a short-lived JWT that your own identity provider issues to your back end. Your back end sends it to `auth.claude.com`, Anthropic's authorization server, as proof that the request comes from your app.

Its expiry is what limits the damage from a leak: whoever intercepts a client assertion can use it until it expires. Configure your provider to issue assertions with a short lifetime, and stay within your issuer's maximum lifetime, which is 1 hour by default.